Before writing a custom HTTP loop to fetch Claude Managed Agents events, consider what it has to cover: `requests` and `httpx` time out per chunk only, so a hard deadline is left to your code. The Python SDK already treats timeout and retry in a sane way, which makes it the better choice. Its methods for the job, under the client's `beta` namespace, are `client.beta.sessions.events.list()` and `client.beta.sessions.events.stream()`.